Oren, a backend developer, already has working Claude Code hooks in a settings file. He wants them to travel with the plugin he is building for his team, and he expects to rewrite them in some new format.

No new format is needed. A Claude Code plugin, which is a directory of components loaded as one unit, keeps its hook configuration in `hooks/hooks.json` under the plugin root. That file has a top-level `"hooks"` key, and its value has the same shape as `hooks` in a settings file. Oren creates the file with that key and fills in the value from his settings file where the empty object stands:

```json
{
  "hooks": {}
}
```

The file belongs at `hooks/hooks.json` directly under the plugin's own directory. It must not go inside `.claude-plugin/`, because components saved there don't load.